Dario, a help desk lead at a logistics company, hears from contractors that the app asks them to approve the company's sign-in settings. Employees on company-managed laptops never see the request. Both groups receive the settings from the same bootstrap server, a server that returns configuration values to the app.

This is the consent rule for `inferenceGatewayOidc`, the Claude Desktop on 3P key that names the identity provider for gateway sign-in. A value delivered by a bootstrap server applies only after the user approves it, unless machine-scoped device management set that server's address. That exception covers the managed laptops.

Dario has options. The `trustBootstrapDelivery` key overrides the default. A value set in an MDM (device management) profile, the local configuration file or the Enterprise Admin Console needs no approval at all.